At a freight-booking company, an engineer's experimental loop hammered the Claude API one afternoon using the same key as the live quote assistant. The team now wants experiments kept on a shorter leash than customer traffic.

Workspaces on Claude Platform fit this need. A workspace separates API usage within one organization and can carry its own spend and rate limits, so each environment gets one:

| Workspace | Role | Limits |
| --- | --- | --- |
| Development | Experiments and testing | Lower rate limits |
| Staging | Testing before release | Similar to production |
| Production | Live traffic, monitored | Full rate limits |

To lower Development's limits, open Rate limits in the Claude Console, choose it in the **Workspace** dropdown menu, and click **Edit** next to a model. A workspace limit can hold a workspace below the organization's limits but cannot raise them, and organization-wide limits always apply.